**A write to `/mnt/memory/todo.md` that fails**

An agent with a store named "Demo Memory" attached tries to save `/mnt/memory/todo.md`, and the write fails. The file sits beside the store's directory rather than inside it, and Claude Managed Agents keeps that parent location read-only. The store's own directory is `/mnt/memory/demo-memory/`, named by lowercasing the display name and swapping each stretch of non-alphanumeric characters for one hyphen. Every attached memory store, a beta container for text that survives across sessions, gets such a directory under `/mnt/memory/`. The exception is Amazon Bedrock, where access goes through service-run memory tools and no sandbox directory is involved.